Norges Bank Investment Management (NBIM) appears in Anthropic's article "Building AI agents for financial services" as a user of Claude. According to that October 30, 2025 article, NBIM employees saved hundreds of cumulative hours per week by using Claude on analytical and operational tasks. The hours are cumulative, a total across employees rather than a per-person figure.